**Streaming input as a way to redirect Claude (Claude Agent SDK)**

Streaming input lets an application built on the Claude Agent SDK send Claude a new instruction directly. During a tool approval request, when Claude is waiting for the `canUseTool` callback to allow or deny a call, this is the "redirect entirely" response. The instruction bypasses the current tool request, and Claude gets entirely new instructions to follow. It is meant for a complete change of direction. A nudge toward a nearby alternative is handled differently, by denying the call with a message that carries the guidance.